**The file reference in a PowerPoint Skill response**

A file reference is what a Claude Messages API response includes after the PowerPoint Agent Skill (`pptx`) has made a presentation. The presentation itself is created inside the code execution container, where the Skill's code runs, and is saved there as a file. The reference carries a file ID. An application extracts that ID from the response and supplies it to the Files API, which uses it to download the presentation.